A project-management startup wants its assistant to reach an issue tracker whose vendor hosts a remote Model Context Protocol (MCP) server. The developer's backlog holds a ticket to write a go-between program that speaks the protocol and relays calls for an app that already sends Messages API requests to Claude Opus 5.6 (`claude-opus-5-6`).

The MCP connector removes the need for that program. It connects to remote MCP servers from the Messages API without a separate MCP client. The connector is grouped with the Claude API's server tools, alongside web search, web fetch, code execution, the advisor tool, and tool search. Tools in that group run on Anthropic's infrastructure with no handler code in the application. The fit depends on the server being remote, as the vendor's is. Building your own MCP client remains the alternative route.